Outbound Provisioning is the PingOne setting that turns on SCIM provisioning to Claude. It sits on the Provisioning tab in the settings of the Claude application. After enabling it, the admin enters the SCIM endpoint URL and access token from the WorkOS setup flow in Claude's Identity and access settings. This step applies only to Enterprise plans and eligible Console organizations.